Billing and capacity can diverge on Claude Opus 5.6. One short piece of text is left off the bill, yet it occupies part of the context window and is counted against any task budget. A developer planning how much space a conversation has should allow for it, even though the developer never wrote it. That text is the note the API places in the system prompt to tell the model its approximate writing speed.